Screenwriters using a script-notes tool ask things like "Where does the detective first lie?" and expect the matching line to light up. The tool currently searches the script for whatever Claude quoted, which picks the wrong spot when a line repeats.

Citations in the Claude API C# SDK give positions directly. A plain text document, sent as a `DocumentBlockParam` with a `PlainTextSource` and `Citations = new CitationsConfigParam { Enabled = true }`, produces `CitationCharLocation` entries. Each exposes `CitedText`, `StartCharIndex` and `EndCharIndex`, so the quoted words arrive with their character range:

```csharp
foreach (var citation in text.Citations ?? [])
{
    switch (citation.Value)
    {
        case CitationCharLocation c:
            Console.WriteLine($"{c.CitedText} (chars {c.StartCharIndex}-{c.EndCharIndex})");
            break;
    }
}
```

`text` is a `TextBlock` from the response, and its `Citations` is null when nothing is cited. Scripts sent as PDFs would yield `CitationPageLocation` entries instead.